**Forward proxy trust in MCP tunnel images (Claude Enterprise)**

An MCP tunnel in Claude Enterprise runs a tunnel stack in your network, and two of its parts, the setup component and the tunnel client, can reach Anthropic through your HTTP forward proxy. That forward proxy is a different thing from `mcp-proxy`, the stack's own proxy. The stack ships as two container images. One is `tunnel-client`. The other is `tunnel-gateway`, which runs both the setup component and `mcp-proxy`.

Some forward proxies intercept TLS to inspect the connections that pass through them. Any tunnel image whose connections are inspected has to trust the forward proxy's certificate authority (CA). You arrange this by building your own image on top of the published one, with the CA certificate added.

Adding the CA has a security cost, since the trust lets the forward proxy read tunnel tokens. Whoever holds a setup token can add or revoke a CA on the tunnel, and a holder of both the setup token and the connect token can impersonate the stack's proxy. For that reason, you build only the images that your inspection choice calls for and leave any other image as published.

Building your own image also changes what signatures can tell you. Anthropic's release workflow signs the Helm chart, `tunnel-gateway`, and `tunnel-client`. Helm, Argo CD, and Docker ignore those signatures, so checking them with cosign 3 or later is your job before every install or upgrade. The image that you build carries no Anthropic signature, which means the check vouches for the published artifacts only. Keeping the images that you build current is your responsibility as well.